Fatima leads a platform team and is tidying her Claude Code setup. She has three small annoyances: arrowing through a long settings menu to find one option, guessing which of her skills take the most tokens, and a usage screen that failed to load.

Each has a single-key answer in Claude Code's `Settings` keybinding context:

- **/** runs `settings:search`, which enters search mode.
- **T** runs `settings:sortByTokens`, which toggles sorting the `/skills` list by token count. Pressing T again switches that sorting off.
- **R** runs `settings:retry`, which retries loading usage data after an error.

So Fatima presses / in the settings menu to search, opens `/skills` and presses T to order the list by token count, and presses R when the usage data shows an error. These keys are defaults, and she can assign others in a `Settings` block of `~/.claude/keybindings.json`, opened with `/keybindings`.